Margin can vanish with nobody able to say where it went when a scope change is quietly absorbed into a price negotiation. A request for an earlier first article tacked onto a price ask is one such case, and customers often combine requests this way. The remedy is a separately priced line for the scope change in the quote revision, with the estimator choosing whether to treat it as a concession or a new requirement. Claude gets this guidance from the Claude for Manufacturing plugin's `quote-build` skill.